**Claude Desktop for Windows: MSIX packages for central deployment**

The MSIX packages of Claude Desktop for Windows let administrators on Team or Enterprise plans roll the app out automatically across an organization and manage its installations and updates centrally. Anthropic offers them for deployment through Microsoft Intune, SCCM, Group Policy, or PowerShell. When the rollout has to be silent, with no user interaction, the administrator uses the MSIX package directly with the organization's enterprise management tool.